**Decision Guide: Choosing an Output from the Zebra BI Plugin for Claude**

The Zebra BI plugin in the Claude marketplace builds data stories, which are narratives drawn from a dataset and illustrated with Zebra BI charts. Its listing gives these export options for a story: a PDF, a shareable artifact page, or PowerPoint and Excel files with live Zebra BI visuals. The cases below match a need to an option or skill.

**Readers should get the whole story on a single shareable page.** Choose the story-artifact skill. It produces one Claude artifact page that holds the story's Zebra BI charts, laid out with the key message, the KPIs (key performance indicators), a section for each supporting message together with its chart, and an indication of where to look next.

**The story is needed as a file.** A PDF, a PowerPoint file and an Excel file are all available. The PowerPoint and Excel files are the ones described as having live Zebra BI visuals.

**The files should carry a particular brand.** Use story-brand. It determines the brand for the PDF, the PowerPoint deck and the Excel workbook around the Zebra BI charts, and it also determines the voice of the written narrative.

**Only a visual of selected Excel data is needed.** The excel-visual skill turns the selection into a Zebra BI chart or table in IBCS notation, the notation that Zebra BI visuals follow. Actuals appear against previous year, plan or forecast, and green and red mark the variances between them.